With a sales PDF already stored on Claude Platform and its ID in hand, the developer of a coffee roaster's wholesale dashboard drafts a request. She is unsure which fields nest where and has put the label next to the ID.

A PDF or text file uploaded through the Files API enters a Messages API request as a `document` content block. In TypeScript:

```typescript
{
  type: "document",
  source: { type: "file", file_id: uploaded.id },
  title: "Q4 Report",
  citations: { enabled: true },
}
```

There are two levels. Inside `source` go `type: "file"` and the `file_id`, taken here from the upload result `uploaded`. On the block itself go `title` and `citations`, so her label moves up one level. The block belongs in the user message's `content` array and needs no beta header. Amazon Bedrock and Google Vertex AI do not provide the Files API.